AWS Ops Agent, as used in the AWS Agents for DevSecOps plugin for Claude Code, runs telemetry queries across five tools: Grafana, Datadog, Splunk, New Relic and CloudWatch. One example prompt from the plugin's listing involves the first of these: "What's alarming in my Grafana dashboards?"